The beta transparency log in Claude Platform's Access Transparency feature is provided to customers for their information. Anthropic has not designed or certified it to satisfy any security, privacy, or regulatory requirement. The log offers signed checkpoints and Merkle proofs through the Compliance API so that changes to committed events can be detected, but each customer remains responsible for determining whether it fits that customer's own obligations.